`approve($event)` stands for developer-written logic in a PHP event loop for Claude Managed Agents (beta namespace); the SDK does not provide it. Its job is to decide whether a paused tool call is allowed or denied, either by asking a person or by applying the application's own rule. For an unattended run, the answer should be `deny`.

```php
use Anthropic\Beta\Sessions\Events\ManagedAgentsUserToolConfirmationEventParams;

// PHP SDK 1.0.0+
$confirmation = ManagedAgentsUserToolConfirmationEventParams::with(
    result: approve($event) ? 'allow' : 'deny',
    toolUseID: $event->id,
);
```